Jupyter setup in the Bio-Research plugin's scvi-tools environment reference takes three commands. The first installs ipykernel, and the second registers a kernel for the current user with the name `scvi-env` and the display name "scvi-tools". The third installs matplotlib and seaborn, which the reference lists for interactive plots.

```bash
# Install Jupyter kernel
pip install ipykernel
python -m ipykernel install --user --name scvi-env --display-name "scvi-tools"

# For interactive plots
pip install matplotlib seaborn
```